An Owner or Primary Owner who wants a list of invitations, role changes, and group changes doesn't have to enable the Compliance API or create an API key to get one. The Enterprise Admin Console can deliver those events as a zipped CSV file, although certain administrator changes, like new API keys or saved Claude Desktop configuration and permission policies, won't be in it. This is the audit log export, started with **Export logs** under **Compliance** at **Organization settings > Desktop 3P > Telemetry & updates**.